Client-side tools add no separate fee on the Claude API. A request that uses them is priced like any other: input tokens, which include the contents of the `tools` parameter, plus the output tokens generated. Server-side tools start from the same token charges but can add a usage-based charge of their own. Web search is one such tool, billed per search performed at $10 USD per 1,000 searches on the Claude API, in addition to tokens.